**Retry with an earlier token: steps and limits**

Retry is the Resumable Messages option (Claude Platform, beta) that reuses a previous resuming request, meaning a request that carried a resumption token. It applies when a turn is unfinished and no newer token can be used. Send that previous request once more with the token and blocks that belonged to it, then throw away every response that arrived afterward. Two limits apply. The option stops working once that token expires, and server tools can execute a second time.